"Respond to a compromised MCP tunnel" and "remove one cluster or host" are the two procedures that replace full removal of an MCP tunnel in Claude Enterprise. The first applies when you suspect a compromise. The second applies when another cluster or host keeps serving the tunnel. Research preview tunnels add a prerequisite: read "Upgrading from research preview" first. Such a tunnel's page in claude.ai shows a **Beta** badge or **Beta token**, or it has no **Connect tokens** section.